Colors and other small details of a slide deck are for the presenter to adjust by hand. The bigger jobs, producing a fast first outline of the important sections and later reworking the structure, are the ones to delegate, which also avoids time spent copying and pasting from a paper. When a presentation is built in Claude.ai, the recommended split gives those larger tasks to Claude.